**Context window size on a cloud provider**

Amira's company runs Claude Code through Amazon Bedrock. To work across a very large codebase, she used to add a `[1m]` suffix to the model name so that Opus 4.7 would get its larger context window, the amount of text the model can hold at once.

That suffix became unnecessary in Claude Code 2.1.287 (October 1, 2026). The release changed Opus 4.7+ (Opus 4.7 and later) and Fable to use a 1M context window by default on Bedrock, Vertex, Foundry and the Claude apps gateway. Amira can drop `[1m]` for those models on those platforms.

Her colleague Ben prefers the earlier size for his own work. He keeps the 200K window by setting:

```
CLAUDE_CODE_DISABLE_1M_CONTEXT=1
```